A new Claude Code worktree can start from a locally cached ref rather than the newest remote commits. This happens when Claude Code's fetch of the default branch fails or times out. It runs that fetch to refresh `origin/HEAD` when 24 hours have passed with no fetch of the repository. No prompt ever appears in your terminal: a needed password, key passphrase or new-SSH-host confirmation from git or ssh simply counts as a failure. All of this applies to the default `"fresh"` base of the `worktree.baseRef` setting.